**`ClaudeAgentOptions(resume=...)` in a scheduled reviewer**

`resume` is the Python Claude Agent SDK option that continues an earlier session. The Claude Cookbook scheduled repository reviewer relies on it for continuity between runs:

```python
ClaudeAgentOptions(resume=...)
```

A resumed session brings the whole prior pass along, so the agent begins with its earlier findings and everything it read already loaded. No separate store has to be built to hold that history. Resuming is one design choice for a scheduled reviewer rather than a requirement, and other jobs are better served by starting a fresh session.